**Q: While testing, my logo uploads just stuck. Now our Claude Linked billing app is live and a popup appears. What changed?**

The app's status did. In **Testing**, **In review**, or **Not approved**, a logo change saves as soon as you upload or remove the logo on the **Appearance** tab in the Claude Console. On a live app, the same action opens a dialog: **Send to review** applies the change, and canceling leaves the existing logo in place. Sending it has a cost, because a logo change on a live app limits new connections to test users until Anthropic approves it (invoiced-billing organizations have no review). Linked billing is a Claude Platform OAuth beta feature.